**Waiting on the first security review of a large codebase**

Priya, a backend developer at a freight company, connected her team's repositories for an automated vulnerability review an hour ago. The browser tab is still open because she is afraid that closing it will stop the work.

She can leave the page. Claude Security, the capability in Claude that watches codebases for vulnerabilities (in beta on Enterprise plans), begins each project with a deep baseline scan. That first scan may take several minutes or several hours, depending on the size of the repositories, and it keeps running after she navigates away. To avoid checking back by hand, Priya can enable email notifications for Claude Security. With them on, she receives an email when the project's scan completes and it has new findings. The email depends on both conditions: notifications enabled and new findings present.